A Google Drive connector gives no indication of whose Drive it is, so a skill can end up reading another company's files as if they were the user's own. Anthropic's Small Business plugin describes the case it wants to avoid: lacking an opportunity-feed connector, `grant-rfp-writer` turns to a Drive owned by a different company and takes that tenant's confidential project notes for the business owner's past performance. Preventing that outcome is the stated purpose of the plugin's shared file `small-business/shared/tenant-scope.md`.